# How to start reporting Claude spend from a script

Suppose a finance colleague wants a monthly figure for what the company spends on Claude, and you would like a program to produce it. Any job that manages a Claude organization from code follows the same order: obtain an admin credential, then call the API built for the task.

**1. Identify the organization.** A Claude Console organization is for building with the Claude API. A Claude Enterprise organization is for using Claude apps such as claude.ai.

**2. Obtain the credential.** Programs manage either kind of organization with Admin API keys and tokens. In a Claude Console organization, a Console Admin API key manages the whole organization, and only admins create one. It is distinct from a Developer API key, which calls Claude in one workspace or several. In a Claude Enterprise organization, an Enterprise Admin API key manages the organization through the APIs its scopes cover, so check that the scopes include the API you plan to call.

**3. Choose the API.** For a spend report, use the Usage and Cost Analytics API. It reports token usage and cost, and it serves Claude Console and Claude Enterprise organizations alike.

**4. Check the name twice.** The Analytics APIs sound similar but answer other questions. They report either Claude Code use or how people use Claude in Claude Enterprise. If the colleague later asks how staff are using Claude in Claude Enterprise, an Analytics API is the right tool. Tokens and cost remain the job of the Usage and Cost Analytics API.

In a Claude Console organization, the Usage page and the Cost page in the Claude Console also show what the organization uses and spends, which helps when you want to look at the figures by hand.